# Case study: one plugin's path through a Claude organization marketplace

Marco, an Owner on a Claude Team plan with Cowork and Skills enabled, receives a meeting-notes plugin prototype from a developer.

**Testing.** He starts with manual upload, adding the ZIP file to a marketplace. Manual upload is the recommended route for prototypes and for trying a plugin before it joins a synced repository.

**Moving to version control.** Three developers soon want to contribute, and Marco wants updates to reach members without further uploads. Both needs point to GitHub or GitLab sync. He connects the private repository `acme-corp/claude-plugins` from GitHub, and an initial sync runs on its own. He keeps "Sync automatically" at its default of on, although the creation flow lets him turn it off.

**Choosing distribution.** An installation preference determines how members get a plugin. "Not available" hides it completely, which suits staging, but members who later gain access can also open versions added while it was hidden. "Available to install" lists it on the Discover tab for members to add. "Installed by default" pre-installs it and lets members turn it off, whereas "Required" pre-installs it with no option to remove it. Marco picks "Available to install."

**A failed sync.** Weeks later a merge breaks the repository and the sync fails. Members carry on with the last synced version of each plugin. Marco reads the failure message, a developer commits a fix, and Marco clicks "Re-sync." Cowork finds that the latest commit differs from the last-synced one, so it reads the manifest, validates each plugin, and updates the marketplace. With no change it would have skipped the sync. He allows up to 30 minutes, since the duration depends on the number of plugins.